Knowing which parts of a draft to check first saves review time, and Claude Cowork will point them out if the prompt includes the line "flag anything you're not confident about." Getting the draft to follow a preferred structure and voice takes a file instead of a phrase: a well-liked example placed in the folder Cowork is working from. Claude Academy names these practices "Ask it to flag uncertainty" and "Add an example to match."